**Questions about Fusion safeguards in the quote-build CAM path**

The Claude for Manufacturing plugin's quote-build skill can time operations from toolpaths built in Fusion. Several of its rules guard against behaviors that would distort those times.

*What does the integrity check catch?* The skill lists the model's bodies and sketches before CAM work and again afterward. Any item absent from the geometry estimate's `bodies_after` / `sketches_after` fails the step.

*Why does creation order matter?* Operations cannot be reordered, so they are created in `op_seq` order, inside one setup per `setups` row with stock and stock-to-leave set explicitly.

*Is `isToolpathValid` enough?* No. It is required, but the skill notes that a valid toolpath has cut the wrong region before. After generating and polling `isGenerating` / `hasToolpath` (and clearing any existing toolpath before regenerating), the skill reads the points and tests them against the op's intent: outside the boss, inside the pocket, within the hole. Each op records points read, points inside the intended region, and pass or fail. An op that fails gets no time.

*Does `getMachiningTime` include tool changes?* According to the skill, it ignores the tool-change time it is given. The CAM path therefore multiplies the Plant context's `Tool change min` by the op's tool-change count and adds the result.

*What if the CAM setup only roughs the part?* Those times are labelled rough-only. A finish pass that the setup does not cut is added by the formula-based feature path and labelled as coming from it.

*Which diameter applies to a chamfer?* Chamfers and small features use the effective cutting diameter or the plant's fixed feed. The tool's nominal diameter is never used for them, and the feature path applies the same chamfer rule.